**How to Put Claude to Work on Meeting Records with TwinMind**

TwinMind is an app that records what happens in meetings as notes, summaries and transcripts. Its connector for Claude, listed in the Claude marketplace, lets Claude draw on those records. The connector works with your existing TwinMind account. Three kinds of request match what the connector lets Claude do.

**Ask about a past discussion.** Claude can search your meeting notes and summaries. A question such as "What did we decide about the Q4 launch?" receives an answer grounded in conversations that you actually had.

**Ask what you owe.** Tasks and action items are retrievable too. Claude can surface the items that were assigned to you, and it can do so across all of your meetings, so the request does not need to be limited to a single one.

**Ask for work that depends on a whole meeting.** When a short answer is not enough, Claude can fetch complete summaries and transcripts. With that full context it can draft a follow-up, recap the decisions that were made, or prepare you for your next call.

These requests can be combined in one sitting. You might first ask what was decided about a launch, then ask which of the resulting action items are yours, and finally ask Claude to pull the full transcript and draft a follow-up from it.